**Pay-as-you-go makes me nervous. How do I stop Claude usage credits from running up a big bill?**

Usage credits on Claude's Pro, Max, and Ultra plans come with three spending controls. The monthly spend limit caps how much you'll spend on credits each month: click "Adjust limit" in Settings > Usage to set it. Anyone who wants no spending restriction can select "Set to unlimited" instead. Auto-reload automatically purchases more credits when your balance drops below a threshold you set, and it's available only on the web. Usage alerts notify you as you approach your usage credit limits. For your concern, begin with the monthly spend limit, since usage on credits stops once you reach it.